**Can I reuse the environment key to check the queue?**

*My self-hosted Claude Managed Agents worker already authenticates with `ANTHROPIC_ENVIRONMENT_KEY`. I assumed the same key covers everything under the environment, including queue statistics and stopping work. Right?*

No. The environment key, generated in the Console on the environment's page, is what your worker uses. The work queue `stats` and `stop` calls are control-plane calls, so they authenticate with `x-api-key` and not with the environment key. They also take the `managed-agents-2026-04-01` beta header. The two endpoints concerned are:

```
GET /v1/environments/{id}/work/stats
POST /v1/environments/{id}/work/{work_id}/stop
```

Make these requests from somewhere other than the worker host, so the API key stays out of reach of agent tool calls.